**403s from Sentry in SSO-enforced organizations**

403 errors seen on Sentry's own org are the reason Anthropic's Sentry triage quickstart tells users to treat any SSO org as a possible failure case until a manual run shows otherwise. By the quickstart's account, an SSO-enforced or otherwise policy-restricted organization can refuse the token on every call. The token in question comes from the server's own OAuth flow, is tied to the approving user and carries that user's standing in the org, which is what `Bearer` means to Sentry's hosted MCP server.